New users often do not know where to start or what a plugin is capable of, and Anthropic's ip-legal plugin addresses both gaps with a single offer once the practice profile is written. Unless a concrete first task was already named in the interview, Claude offers a tailored capability list and recommends `/portfolio` as the opening command, since it is the quickest way to see whether the plugin's portfolio register agrees with the actual one. The step is defined in the cold-start-interview skill in the claude-for-legal repository.